Shortly before a client demo, a QA tester named Fatima finds that the support chat in an iPhone build is misbehaving. She has little time and wants a quick checklist, plus somewhere deeper to look if that fails.

The `contact-center/ios` skill in the partner-built Zoom plugin for Claude covers the Zoom Contact Center SDK for iOS and comes with supporting files. `RUNBOOK.md` is described as a 5-minute preflight and debugging checklist, so it fits the time she has. Four more files appear as quick links:

1. `concepts/sdk-lifecycle.md`
2. `examples/service-patterns.md`
3. `references/ios-reference-map.md`
4. `troubleshooting/common-issues.md`

Fatima can run through `RUNBOOK.md` first and open `troubleshooting/common-issues.md` if the problem remains. The skill lives in Anthropic's `anthropics/knowledge-work-plugins` repository under `partner-built/zoom-plugin/skills/contact-center/ios/`.